The `computer_toolset_20260801` toolset is required for computer use with Claude Sonnet 5.6. Applications that use the `computer_20251124` tool need to move to this toolset, and the move includes updating the agent loop as well as the tool definition. Claude Sonnet 5.5 accepts `computer_20251124` on Amazon Bedrock, but a request that sends it to Claude Sonnet 5.6 gets a 400 error.